**I record my show on Riverside and just spotted a Riverside plugin in the Claude marketplace. I figured it only lets you look through old episodes and transcripts. Is it basically read-only?**

It does more than read. The Riverside plugin in the Claude marketplace, an Anthropic verified plugin for the Riverside podcast and recording platform, is listed with four capabilities. Two of them match what you expected: browsing recordings and searching transcripts. The other two go further, since the plugin can also manage content and publish clips. For publishing, the listing names three destinations: YouTube, TikTok, and Instagram.